**Update Compliance Settings (Claude API, beta)**

Update Compliance Settings is a beta organization endpoint of the Claude API that changes your organization's Compliance Settings. It is called with the POST method at `/v1/organizations/compliance_settings`. That path is shared with Get Compliance Settings, the endpoint that retrieves the settings, so the HTTP method determines which of the two operations runs.

```
POST /v1/organizations/compliance_settings
```